**Grouping failed API requests by cause**

Sofia supports an internal help desk that gets tickets saying only that Claude Code "errored out." She sorts failures with text patterns over error messages, and the patterns keep missing cases.

Claude Code tracing (beta) gives her structured fields on the `claude_code.llm_request` span, the record of an API request. `success` is `true` or `false`. When the request failed, the span adds these attributes:

- `status_code`, the HTTP status code
- `error`, the error message
- `error_class`, a short token such as `api_timeout` or `server_overload`

Sofia filters on `success` being `false`, groups by `error_class`, and reads `error` only when she needs the wording for a ticket. `error_class` requires Claude Code v2.1.268 or later, so for machines on earlier versions she relies on `status_code` and `error`.